Before a client meeting, a financial advisor may want an executive summary to carry in, a walkthrough of the client's estate snapshot, or a check for risks and gaps in the planning. Each of these can be asked of Claude through an estate-planning plugin in the Claude marketplace. The plugin that offers them is Wealth.com.